A usage rate of 1.1x the standard API rates on a Claude Enterprise plan comes from one setting. It affects Claude Sonnet 4.6, Claude Opus 4.6 and the models released after them, and it makes no difference whether the plan is sales-assisted or self-serve. The organization pays this rate when it has US-only inference turned on.